A database administrator lets developers use Claude Code but wants writes to the shared database stopped before they run. He also wants a routine lint command approved without anyone clicking through a prompt.

These goals map to two hook events, and both answer inside `hookSpecificOutput`, with different fields. A `PreToolUse` hook sets `permissionDecision` to allow, deny, ask or defer, with a `permissionDecisionReason`:

```json
{
  "hookSpecificOutput": {
    "hookEventName": "PreToolUse",
    "permissionDecision": "deny",
    "permissionDecisionReason": "Database writes are not allowed"
  }
}
```

A `PermissionRequest` hook answers a permission request on the user's behalf, using `decision.behavior`, which is either allow or deny:

```json
{
  "hookSpecificOutput": {
    "hookEventName": "PermissionRequest",
    "decision": { "behavior": "allow" }
  }
}
```

Ask and defer are not options for `PermissionRequest`.